Confirmation from the Anthropic account team should come before anyone depends on Zero Data Retention (ZDR) for Claude Opus 5.6 on Claude Models on Google Cloud (Google managed). This holds for customers with a bucket too: on that platform the model's data might not be written to it, and eligible customers can qualify for ZDR on the model with no bucket at all. The account team is also the access route there for Enterprise Frontier Safeguards (EFS), the beta ZDR offering, which organizations holding a Business Associate Agreement (BAA) with Anthropic can't currently get on that platform.